# Pre-launch checklist for a multiagent application on Claude Managed Agents

Confirm these items before releasing an application in which several agents share a session, each working in its own session thread.

**☐ The team knows that this is a beta.** Session threads are part of Claude Managed Agents, whose beta header is `managed-agents-2026-04-01`.

**☐ The target platform offers it.** Four platforms do, all in beta: the Claude API, Amazon Bedrock, Claude Platform on AWS, and Claude Models on Google Cloud (Anthropic managed).

**☐ Transcript deletion has an owner.** Sessions are stateful resources, and a transcript stays until you delete it. Managed Agents does not qualify for zero data retention (ZDR), apart from self-hosted Managed Agents under Legacy ZDR.

**☐ The budget amount is in the right unit.** A session budget is given in cents: "500" is $5, not $500.

**☐ The budget is sized for the whole session.** All threads share one cap. Each thread's cost is priced at its own served model, and threads pause independently as the cap is reached.

**☐ The client listens on the primary thread.** The session-level stream, `/v1/sessions/{session_id}/events/stream`, is the primary thread. Blocking events from subagents, such as tool permission requests, appear there, along with the start and end of each subagent's work.

**☐ Detailed logging does not depend on the primary thread alone.** That stream is a condensed view and leaves out the full activity of subagents. If a support screen needs to show what one agent did step by step, it has to read that agent's session thread.